A `404` from the Claude API endpoint `GET /v1/organizations/claude_code/managed_settings/rbac_group_default` has two stated causes. Either the organization has not been enabled for the Claude Code Managed Settings API beta, which is for Claude Enterprise organizations only, or the request lacks the mandatory beta header. Each call that retrieves the default Claude Code managed settings has to send this header:

```
anthropic-beta: ce-claude-code-managed-settings-2026-10-06
```